**Q: I have a few spreadsheets of historical revenue that the agent should crunch. Must I paste their contents into a message?**

No. Claude Managed Agents (beta) lets you upload files and mount them in the sandbox, where they are available for reading and processing. Your spreadsheets can go in as files.

Files also travel the other way in outcome-oriented sessions, where the agent iterates toward a defined result. The agent writes its output to `/mnt/session/outputs/` inside the sandbox. You list those files through the Files API with the session ID as `scope_id`, then download them by ID. That filter requires the `managed-agents-2026-04-01` beta header, as in this Python SDK call:

```python
files = client.beta.files.list(scope_id=session.id, betas=["managed-agents-2026-04-01"])
```

Output files sometimes appear a few seconds after the session goes idle, so list again if one is missing.